If you want Claude to apply your brand guidelines, generate emails in a set way, or work with your issue tracker, you can write that workflow up as a skill of your own. Claude then loads it in claude.ai or the Claude desktop app when the skill is turned on and your task matches its description. Skills that you create for specialized workflows like these are called custom skills.